# Decision guide: which Get Connector Usage field answers your question?

Get Connector Usage (`GET /v1/organizations/analytics/connectors`) is a beta Claude API analytics endpoint for Claude Enterprise organizations, called with a `read:analytics` key.

**"On which surface is the connector used?"** Read the per-surface objects in each row: `chat_metrics` for Claude.ai, `claude_code_metrics` for Claude Code, `cowork_metrics` for Cowork and `office_metrics` for Office Agent. To compare Office apps, open the `excel`, `outlook`, `powerpoint` and `word` entries inside `office_metrics`.

**"What happened while members had Cowork's features inside claude.ai chat?"** That mode is Chat and Cowork unified, reported in `chat_cowork_unified_metrics`, with conversations under `chat` and Cowork sessions under `sessions`. The field is absent where the mode is not available, and a date-range count that cannot be computed is null.

**"Whose credential did people use?"** Choose `managed_auth_distinct_user_count` for Enterprise Managed Auth, the organization-managed credential provisioned through your identity provider, as read from each request's token record. Choose `individual_auth_distinct_user_count` for personal credentials that users connected through their own consent flow.

**"Which grouping suits the auth fields?"** That depends on mint events, which record a managed credential being provisioned for a user's use of a connector. They identify the user but not the surface. Cuts on `user_id` or `rbac_group_id` treat them as observed auth activity, attributed to the user who received the credential. Any cut that groups or filters by `product` ignores them.

**"How far can I trust the read/write split?"** Look at `unclassified_call_count`, which shows how much classified activity the split really covers. Expect many calls there: the MCP spec makes the read-only annotation optional, and the annotation is discarded when connector access controls are active.